**MCP tunnels: two consumers of one tunneled server**

MCP tunnels on Claude Platform give Anthropic's side a path to an upstream MCP server, meaning the MCP server that sits behind the tunnel and receives the traffic. That server can be attached in two places. One is a Managed Agent, and the other is the Messages API. In a Helm deployment, both address it as `https://<route>.<your-tunnel-domain>/<path>`, where `<route>` is a key from `gateway.config.routes` and `<path>` is whatever the server serves at. The feature is in research preview, and nobody can try it before requesting access.